A new hire inherits a warranty-claims chatbot that runs Claude Haiku 5.5 on Microsoft Foundry. In the config she finds `claims-triage` where she expected a model name, and she nearly "fixes" it.

The value may well be right. On Microsoft Foundry, the deployment name is what a request sends. Deployments default to the Claude API model ID, or to the alias where one exists, so a Claude Haiku 5.5 deployment left at its default is called `claude-haiku-5-5`. That default is why Foundry requests often look just like Claude API requests.

Before editing, she checks what the deployment is actually named. If it is `claims-triage`, the config stays as it is. If it kept the default, the request should carry `claude-haiku-5-5`.